# Troubleshooting: an MCP client gets HTTP 400 on its first request

**Applies to:** Model Context Protocol (MCP) clients using Streamable HTTP, revision 2026-07-28, that also support older servers.

**Symptom.** The client sends a modern request to find out which era the server implements, receives `400 Bad Request`, and drops to the legacy `initialize` handshake even though the server is current.

**Cause.** Probing this way is allowed: a client that supports both modern versions (which use per-request metadata) and a legacy `initialize`-based version MAY try a modern request first. The status alone proves nothing, though. Modern servers also return `400` for `UnsupportedProtocolVersionError`, for `MissingRequiredClientCapabilityError` and for header-validation failures. The client SHOULD read the response body before falling back.

**If the body is a recognized modern JSON-RPC error,** the server is modern. This `HeaderMismatch` response is an example:

```json
{"jsonrpc": "2.0", "id": 1, "error": {"code": -32020, "message": "Header mismatch: Mcp-Name header value 'foo' does not match body value 'bar'"}}
```

Stay modern: fix the request, or retry with one of the versions the server advertises as `supported`.

**If the body is empty or unrecognized,** send `initialize` and keep using the legacy version for later requests.

**If the client also supports the deprecated HTTP+SSE transport (2024-11-05),** a further check applies. When the first POST fails with `400`, `404 Not Found` or `405 Method Not Allowed` and carries no recognized modern JSON-RPC error, issue a GET to the same URL. Expect a Server-Sent Events (SSE) stream that opens with an `endpoint` event. Once it arrives, the client can treat the server as HTTP+SSE and should use that transport from then on. A modern server would have sent a recognized error for an unsupported version, an unknown method or a header-validation failure.